# Comparing organization types for a Compliance API integration

What an integration can do with Anthropic's Compliance API depends on how the organization is structured. The two common cases are Claude Enterprise, where a parent organization has other organizations linked beneath it, and a standalone Claude Console organization, which has no parent.

| | Claude Enterprise | Standalone Claude Console |
| --- | --- | --- |
| Who enables the API | The primary owner, for all linked organizations in one step; a parent organization owner under Centralized Management | An organization admin, if the organization is eligible |
| Compliance Access Key | Created in claude.ai | Cannot be created |
| Content endpoints such as chats and files | Reachable with that key and the right scope | Not available |

Suppose the goal is a report of organizations, roles, groups and effective organization settings. Those four endpoint families need the scope `read:compliance_org_data`, which only a Compliance Access Key carries. An Enterprise customer can build the report. A standalone organization has no way to obtain the key.

Enterprise teams should not look for their parent organization in Claude Console. The parent centralizes identity for the linked organizations and carries no workloads, so Claude Console omits it entirely and displays only the Claude Console organizations underneath. That is why it is absent when someone creates an Admin API key.

Standalone teams have a different point to design around. Without Enterprise Frontier Safeguards, an organization admin can turn off the **Compliance API** toggle, and activity that goes unrecorded during the off period can't be recovered afterward. An integration should treat such a period as a permanent gap.